**`deliveryStatus.lastError`**

`lastError` helps a client diagnose connectivity or authentication trouble with its webhook endpoint in the Model Context Protocol Events extension (SEP-3415, created 2026-10-05, Final). Part of the optional `deliveryStatus` object returned on refresh, it MUST, when set, be a server-generated category: `connection_refused`, `timeout`, `tls_error`, `http_4xx`, `http_5xx` or `challenge_failed`. Raw response bodies, headers and status lines from the endpoint MUST NOT appear in it, which keeps it from acting as a response oracle for attacker-chosen URLs. A `CallbackEndpointError` returned synchronously from `events/subscribe` uses the same categories in `data.reason`.